**Reviewing a teammate's checker for the Access Transparency transparency log. Is there a checklist, and does order matter?**

Order matters. A complete run against this beta log, which you read through the Compliance API, has eight steps:

1. Fetch the verifier key set and filter it.
2. Establish the latest checkpoint (the signed commitment to all entries so far).
3. Check the checkpoint's origin line.
4. Verify its signatures.
5. Prove the log is append-only.
6. Prove each event is included.
7. Re-check events seen before.
8. Save.

Look closely at step 8. The checker should store both the checkpoint it verified and a record of each event it verified. Those are your evidence, and the next run starts from them.